One cleanup function at a construction-estimate platform handles every downgrade the same way: move the client's traffic, then clear the client's approval flag. A reviewer asks whether the second step is always right.

It isn't. On Claude Platform, that flag is the mark on the user profile, and zero data retention (ZDR) shares it with Enterprise Frontier Safeguards (EFS). The function needs to branch on `programs.efs.status`.

When the status is `rejected`, stop ZDR, remove the mark, and treat the client as a customer without EFS.

When the status is `active` but the `data_retention_exemption` feature stays `inactive` for more than a few minutes, stop ZDR and keep the mark. Removing it there would end the client's EFS approval.

The first step is common to both branches: stopping ZDR moves the client's requests for models under the platform's ZDR terms to 30-day retention.